Several browser tabs and two logins are open on the desk of a developer who maintains a library-catalog search assistant on Claude Models on Google Cloud (Anthropic managed). She opens the dialog for linking a bucket, and it asks her to choose a storage provider and shows an empty project field.

That behavior is a signal to stop. She is setting up customer-owned storage, the Enterprise Frontier Safeguards (EFS, in beta) feature that keeps Sealed Safety Data in her own bucket. On Claude Models on Google Cloud (Anthropic managed), the **Connect storage** dialog skips the provider question and already contains a project number, namely that of the project whose organization will use the bucket.

If the dialog does anything else, she is in the wrong organization. She should open the Claude Console from that project, return to **Connect storage** on the Data retention page, and check the prefilled number.